**I'm outside the US. Do the dollar prices I've seen quoted for Claude Team seats apply to me?**

Not necessarily. Figures such as $25 per Standard seat on monthly billing, or $20 per seat per month on annual billing, are prices for US customers and exclude applicable taxes. For the Claude Team plan, pricing, currency, and tax handling all vary by region. To see the current pricing for your location, visit claude.ai/upgrade. That page is also worth checking if you are working from a number you noted down a while ago, because prices and plans are subject to change at Anthropic's discretion.